**Where to send a Workspace change from Claude Platform on AWS**

To rename or retag a Workspace on Claude Platform on AWS, the request goes to a host that contains the AWS Region, `aws-external-anthropic.$AWS_REGION.api.aws`, in place of `api.anthropic.com`. This call changes the name:

```bash
curl https://aws-external-anthropic.$AWS_REGION.api.aws/v1/organizations/workspaces/$WORKSPACE_ID \
    -H 'Content-Type: application/json' \
    -H 'anthropic-version: 2026-10-21' \
    --aws-sigv4 "aws:amz:$AWS_REGION:aws-external-anthropic" \
    --user "$AWS_ACCESS_KEY_ID:$AWS_SECRET_ACCESS_KEY" \
    -H "x-amz-security-token: $AWS_SESSION_TOKEN" \
    -H "anthropic-workspace-id: $ANTHROPIC_AWS_WORKSPACE_ID" \
    -d '{"name": "Workspace Name"}'
```

Everything after the hostname is the standard path of the Update Workspace endpoint, ending in the ID of the target Workspace.